**Does the choice of Default UI or Custom UI rule out breakout rooms?**

Choosing between Default UI and Custom UI for a Windows app on the Zoom Meeting SDK does not decide whether breakout rooms are available. Either mode supports them, according to the "Breakout Rooms Example" guide that the partner-built Zoom plugin ships in Anthropic's knowledge-work-plugins GitHub repository. In the guide's words, the functionality "works with **both Default UI and Custom UI**."